A direct read of a Claude Design project's data and a request for a render token look identical in older Compliance API records from `GET /v1/compliance/activities`. They differ in reach: the token request makes the project's files available for as long as the token lives, while the direct read also takes in conversations if the reader has access to them. Both were logged with the same `surface` value, "project_data", on the `design_project_viewed` activity. Since that activity type is retired, new reads of either kind go unrecorded.